**Filtering Claude usage by product and reading per-user counts from C#**

Filtering the usage and cost reports to Claude Meetings became possible in the Anthropic C# SDK on 2026-12-14 with 13.21.0, the release that also brought chat and session tags to those reports. Filtering to Claude Science followed on 2026-12-18 with 13.23.0. That later release supplied per-user figures too: connector file upload and download counts in user analytics, and a tagged request count for each user in the analytics users report. Plugin IDs appeared in organization plugin analytics on 2026-12-16, in 13.22.0.